**New to Claude Code. What should I configure before my first real task?**

Probably nothing. A fresh session makes four choices for you:

1. Interactive terminal and VS Code sessions begin in auto mode, where Claude skips routine approvals and a classifier model checks actions.
2. The model is Claude Opus at medium effort, on most plans and providers.
3. Claude decides whether to hand work to subagents.
4. The conversation gets compacted as it grows.

Leave these as they are until a task eats more time, tokens, or interruptions than it deserved. At that point, run `/usage` inside the session to see where the cost went. One of those four defaults is usually the reason, so that tells you which to change.